Lowering effort is the preferred way to make Claude responses faster or cheaper on Claude Platform, ahead of turning off thinking. The difference shows up on the occasional difficult request. With reduced effort, thinking stays available, so Claude can still reason about a hard input when one arrives. Turning off thinking, on models that allow it such as Claude Haiku 5.5, removes that reasoning from the request and lowers quality on tasks with several steps.